**Worked example: approving paid eval runs under the single-agent-loop skill**

Suppose a team applies the single-agent-loop skill from Anthropic's anthropics/single-agent-loop-kit to a support agent, with a plan to merge the orders and shipping subagents and then fold the returns subagent into a skill.

The first spend is the baseline. The skill has Claude stop beforehand and state the run's size: how many conversations, an estimate of the tokens, and what that estimate is based on. The baseline step is finished once the current system has a score the person trusts.

At the check-in after the baseline, Claude names the merge and the one eval run it needs, the new variant, with its estimate. An as-tool change would also need one run. The person's yes covers building the merge and running that eval once. Claude does not stop again between the two, but before the run it writes one line saying what it exercised with no model (unit tests, an offline run) and what the paid run will be the first to exercise.

The merge sits on its own branch or commit. Claude runs `scripts/compare.py` against the last kept variant, and the merge step is done because one pair is merged and compared. Claude recommends keep, fix or revert, or a rerun if the result is unclear. The earlier yes covered neither keeping nor rerunning, so the person decides now, and more reps would need a separate yes. Claude then ticks the item in `single-loop/PLAN.md` and records the numbers and decision under "Changes".

The same check-in names the returns fold. Because that fold produces a skill, it lists two runs: the new variant and the with-and-without-skill check on that domain's tasks.